Following a friend's notes, the developer of a weather-briefing bot for sailors selects a workspace on the Claude Console's Data retention page, but the selector for his AWS KMS key never shows up. His friend's organization didn't have this problem.

His organization has legacy zero data retention (Legacy ZDR), which adds two steps when attaching a customer-managed encryption key (CMEK) to a Claude Platform workspace:

- After selecting the workspace, select **Standard data retention** so that **Encryption key** appears.
- After choosing the key and clicking **Save**, click **Accept** on the data retention terms.

The usual step of ticking the CMEK-documentation checkbox and clicking **Confirm** remains part of the flow. Attaching can't be undone: the key can't be removed or replaced, and Anthropic can't recover the protected data if it is deleted.